**Q: Allowlist plus blocklist together on self-hosted Claude Managed Agents: supported?**

No. For the server-wide domain list you pick one of two settings. `web_tools.allowed_domains` confines every agent to the domains you name and their subdomains, while `web_tools.blocked_domains` shuts out the domains you name. The two can't be combined.

Whichever you choose, it limits what agents read and has no effect on search queries: each `web_search` query is still sent to the search service. Adding either setting also turns on web tools for the server, and you need to apply the change after editing the settings file.